### Billing errors and external key webhooks from 2026-11-17 in PHP

A contract spend limit error on messages got its code, `contract_spend_limit_reached`, in the Anthropic PHP SDK release of 2026-11-17. That release, version 1.10.0, also gave linked billing refusals their own error codes and introduced `user_profile_billing_not_authorized`. Webhooks gained events for the failure and the recovery of an external key. On the request side, the SDK added beta support for a billing parameter called `billing_policy`.